An eval audit examines three parts of an eval for a Claude-powered app: its cases, its runner and its grader. The `/claude-api hillclimb` flow, which improves the app through repeated eval rounds, runs this audit before climbing begins. Evals that were not built through `/claude-api build-eval` have not been through these checks. The flow also has a shorter list of checks that must pass before round 1, but that list is only a subset of the full audit checklist.